**Scroll actions in Claude Code**

Scroll actions are the named commands behind the scrolling shortcuts in Claude Code's fullscreen rendering, a research-preview mode of the CLI that scrolls the conversation inside the app. They are rebindable, so you can attach them to different keys. One example is `scroll:bottom`, the jump-to-bottom action. The full set also contains half-page and full-page variants that come with no default binding, meaning no key triggers them until you assign one.